Preparing slides for the board, a marketing vice president asks Claude for a single percentage: the share of the company's whole funnel that can be credited to Common Room. The roi-attribution skill in the Common Room plugin says this figure can't be produced yet. Its reason is that rep action rows can't be filtered by account, contact or domain, so whole-funnel attribution isn't possible yet.

The skill tells Claude to say so up front when a question needs whole-funnel attribution, and to offer the closest available path. For this request that is outcome numbers alongside an activity trend, labelled as correlation; account-level attribution for one rep, segment or month is another path. The skill also sets a firm rule: "Never estimate attribution from a sample and present it as a total."